The improve-big-cartel-mobile-navigation skill is part of BigCartel Sales & CRO Skills - Automations.app, a plugin in the Claude marketplace. It makes a Big Cartel storefront easier to shop on mobile. The skill does this in three ways: clearer home and category paths, accessible product cards, and nonblocking calls to action.